The data controls of a Google project are addressed by project number at /v1/organizations/providers/google/projects/{project_number}/data_controls, where GET reads them and POST changes them. Either request produces an `*anthropic.BetaGoogleManagedProjectDataControls` in Go. The Anthropic Go SDK exposes the pair as the beta methods `Get` and `Update` on `client.Beta.Organization.Providers.Google.Projects.DataControls`. In the example, `client` is the SDK client, `ctx` is a `context.Context` and `projectNumber` is a string.

```go
// query is an anthropic.BetaOrganizationProviderGoogleProjectDataControlGetParams
controls, err := client.Beta.Organization.Providers.Google.Projects.DataControls.Get(ctx, projectNumber, query)

// params is an anthropic.BetaOrganizationProviderGoogleProjectDataControlUpdateParams
updated, err := client.Beta.Organization.Providers.Google.Projects.DataControls.Update(ctx, projectNumber, params)
```